**Worked example: the life of a Zoom Phone shared line group**

A developer is building an integration that manages shared line groups (SLGs) through the Zoom Phone API, using the endpoint inventory in the partner-built Zoom plugin (anthropics/knowledge-work-plugins). She first has to choose the right tag. Shared Line Appearance has a single operation, `GET /phone/shared_line_appearances` (`listSharedLineAppearances`). The separate Shared Line Group tag has 16 operations under `/phone/shared_line_groups`, covering groups, members, phone numbers and policies, so she works there.

She lists the existing groups (`listSharedLineGroups`), creates one (`createASharedLineGroup`) and reads it back (`getASharedLineGroup`):

```
GET  /phone/shared_line_groups
POST /phone/shared_line_groups
GET  /phone/shared_line_groups/{sharedLineGroupId}
```

Next she adds members (`addMembersToSharedLineGroup`) and assigns phone numbers (`assignPhoneNumbersSLG`). The path parameter, named `sharedLineGroupId` on some operations, is named `slgId` on these:

```
POST /phone/shared_line_groups/{slgId}/members
POST /phone/shared_line_groups/{slgId}/phone_numbers
```

For the group's policy she uses GET (`getSharedLineGroupPolicy`) and PATCH (`updateSharedLineGroupPolicy`) on `/phone/shared_line_groups/{sharedLineGroupId}/policies`. Policy settings have their own path, `/phone/shared_line_groups/{slgId}/policies/{policyType}`, which takes POST (`addSLGPolicySubSetting`), PATCH (`updateSLGPolicySubSetting`) and DELETE (`removeSLGPolicySubSetting`).

Later one member leaves and one number is no longer needed. She unassigns the member with `deleteAMemberSLG` and the number with `deleteAPhoneNumberSLG`:

```
DELETE /phone/shared_line_groups/{slgId}/members/{memberId}
DELETE /phone/shared_line_groups/{slgId}/phone_numbers/{phoneNumberId}
```

Both paths also have shorter forms. DELETE on `/phone/shared_line_groups/{slgId}/members` (`deleteMembersOfSLG`) unassigns members, and DELETE on `/phone/shared_line_groups/{slgId}/phone_numbers` (`deletePhoneNumbersSLG`) unassigns all of the group's phone numbers.

The group itself is updated with PATCH (`updateASharedLineGroup`) on `/phone/shared_line_groups/{slgId}`, and DELETE (`deleteASharedLineGroup`) on that path deletes it.